Getting a Slack channel ready for removal from Claude Tag takes its own `terraform apply`, ahead of the one that destroys the resource and can't be reversed. This preparatory apply lifts the resource's protection and switches Claude off, since the beta Claude Tag API (Claude Enterprise organizations only) usually refuses removal while Claude is on. Claude's on or off value is left untouched with a restricted compliance configuration. The two lines are `enabled = false` inside `settings` and `deletion_protection = false` outside it:

```hcl
resource "anthropic_beta_claude_tag_slack_channel" "incidents" {
  slack = {
    workspace_id = "T01ABCD2EFG"
    channel_id   = "C0123456789"
  }

  deletion_protection = false

  settings = {
    enabled = false
    # keep the channel's other settings here
  }
}
```